A user who wants Claude to check a PTO balance is asking something that should be answered from their own Paycor data. The same holds for other questions about HR, payroll, benefits, time or employee data that depend on what Paycor holds, and for a direct request to "ask WISE". In the Paycor WISE Assistant plugin, which brings Paycor's AI-powered assistant into Claude, the skill meant for these questions is `ask-wise`.